**I've always started cold emails by saying something nice about the other company. Would Claude keep that line when it uses the outreach-composer skill?**

The skill's instructions say to remove it. The Slop Test, a reference file of the outreach-composer skill in Anthropic's small-business plugin, asks in its third fast check whether a draft opens with a compliment about the prospect's business, and tells Claude to delete the compliment if so. It singles out "I've been following your work and I'm impressed by what you're building" as the single most recognizable opener in cold email. According to the file, everyone uses that line, so the recipient reads it as a sign of a mass send.